A reviewer evaluating Claude may want both accessibility and security paperwork from Anthropic. For the Claude web and mobile apps, Accessibility Conformance Reports (VPATs) can be had by asking for them. For security, the documentation includes ISO 27001 and ISO 42001 certificates as well as SOC 2 Type II reports, and it is available on Anthropic's Trust Portal.